A finance partner asked for June's Claude project activity, and the developer's report stopped at 29 June. He had set the end of the range to 30 June.

On Get Project Usage, the beta Claude API endpoint `GET /v1/organizations/analytics/projects` (Claude Enterprise plan, `read:analytics` key scope, new projects experience), `ending_date` is exclusive. To include 30 June, he names 1 July:

```bash
curl -G https://api.anthropic.com/v1/organizations/analytics/projects \
    -d 'starting_date=2026-06-01' \
    -d 'ending_date=2026-07-01' \
    -H 'anthropic-version: 2026-10-21' \
    -H "Authorization: Bearer $ANTHROPIC_API_KEY"
```

The parameter is a UTC date in YYYY-MM-DD format and is valid only together with `starting_date`, the inclusive start of the range. It can be at most today and at most 366 days after `starting_date`. Left out, it defaults to today; that default is resolved once, when the first page is served, and reused for the remaining pages of the sequence.